`make dev && make test` is the first setup step of the `openshell-policy/` demo in anthropics/claude-quickstarts, run from that directory:

```
make dev && make test
```

It produces a Python venv holding the demo's `agentpolicy` tool and the generated gRPC client, then runs the unit tests. Those tests need neither API access nor an OpenShell installation. They execute `../openshell/on-work.sh` for real, but against a stub `openshell` command. When `openshell-prover` is on PATH, `tests/test_real_prover.py` runs too.